**One signature covers all binaries in a Claude Code release**

Confirming that a Claude Code binary came from Anthropic works as a chain: a GPG signature vouches for a list of SHA256 checksums, and each checksum vouches for one platform's binary. The full chain exists starting with release `2.1.89`; earlier releases offer the checksums only, with no detached signature to check them against. The file that holds the checksums, and that Anthropic's key signs, is the release's `manifest.json`.